**Pressing a key once when no count is given**

A key press falls back to a count of 1 if the input has no repeat value, which the expression `input.repeat or 1` handles in a Python desktop driver for Claude's beta computer toolset. Keyboard methods hand nothing back: entering text through `type`, which reads `input.text`, returns `None` too. Asking for the pointer does yield a value, as `cursor_position` answers with `BetaComputerCursorPositionResult(x=x, y=y)`. The pressing method is `key`, with `self.display` standing for your desktop wrapper:

```python
def key(self, context: BetaToolsetCallContext, input: BetaComputerKeyInput) -> None:
    self.display.press(input.text, input.repeat or 1)
```